**Acting once per state change**

Imagine an attestation whose `attested_at` matches the `created_at` of your newest stored `renewed` activity. Today the Security posture endpoint reports `state` `review_due`, so you act, with no Activity Feed event required. Later runs with the same state need nothing more. Should it return to `in_force` and then show `review_due` again, you act again. The same handling covers `check_passing` and `setting_changed`, and `attested` or `changed` activities. This is row 5, an Expected verdict, in the Compliance API daily check.